`prefix_binding_mismatch` entries set half of the pass mark for Arm 3, the fixed-harness run in the three-arm protocol for Claude API preserved-thinking migrations. These entries mark replayed `thinking` blocks whose recorded conversation no longer matches what was sent, and Arm 3 aims for none on the test slice. The other half is an eval score within noise of Arm 1, the existing baseline. A zero is meaningful only if the slice actually replays thinking captured on the target model, such as Claude Fable 5.2.